An infrastructure lead at a game studio worries that capping processor use will crash Claude's work whenever a compile spikes. She is setting up a runner, the process that hosts Claude Code cloud sessions in a self-hosted environment on the studio's network (public beta, Team and Enterprise plans).

A CPU cap won't cause that crash. When a container hits its CPU limit, the kernel throttles it instead of killing processes, so sessions slow down but keep running. A memory limit behaves differently, because reaching it does get processes killed.

For one session, the suggested start is a request of 2 CPUs and a limit of 4 CPUs. The gap between the two lets the session burst above its request during builds. She can set these as Kubernetes requests and limits or her platform's equivalent, treating them as a starting point rather than a requirement.